**Q: I spent ages granting folder access and approving things in the Claude Science app. Now Claude keeps asking again. Where do I reset all that?**

Permissions you gave the standalone Claude Science app don't carry over, so you grant them again in Claude in three places:

- **Folders:** add them from the + menu in the Claude desktop app.
- **Auto or Manual:** pick one in the chat box.
- **Connector actions:** choose "Always allow" when Claude asks. You'll find the same setting under Plugins or Customize > Connectors, depending on which your sidebar shows.

On Team and Enterprise plans, your admin may restrict these options, so some of them might not be open to you.